Switching a saved login's permission mode in Claude, between "Ask every time" and "Always allow," needs your passkey, and you may have to enter the website password again. When you go back to "Ask every time," finish the step that locks the login with your passkey. Until you do, Anthropic still holds the key to decrypt the password. Saved logins, which let Claude sign in to websites for you, are in beta and rolling out gradually on Pro, Max, and Ultra plans in the US.